**The follow-up `messages` array after a tool call with extended thinking (Claude API, Python SDK)**

The follow-up `messages` array carries a tool's output back to Claude Sonnet 5.5. With extended thinking on, it has three entries. First comes the original user message, unchanged. Second comes the assistant turn, set to `response.content`, which holds every block of the first response in its original order. Last comes a user turn with the tool result.

```python
messages = [
    {"role": "user", "content": question},
    {"role": "assistant", "content": response.content},
    tool_result_turn,  # user turn holding the tool_result block
]
```

In the Claude Cookbook's weather-tool test on Claude Sonnet 5.5, this full replay succeeded and ended with `stop_reason=end_turn`.